A greenhouse automation agent borrows its irrigation controls from a vendor's MCP server. The developer passes one tool's schema along untouched, sets `strict: true`, and receives a 400 error that names `x-order`.

Strict tool use, part of structured outputs on the Claude API, applies the feature's schema rules to a tool's input. Keywords outside JSON Schema stay in a strict tool or a raw schema exactly as they were written, and most of them trigger a 400 error naming the keyword. The Python and TypeScript helpers move such keywords into `description` only for JSON outputs, so removal here falls to the developer. The vendor's field:

```json
{ "type": "integer", "x-order": 1, "nullable": true }
```

becomes:

```json
{ "type": ["integer", "null"] }
```

The type list stands in for OpenAPI's `nullable`. Some rules and limits differ on Claude 5.5 and earlier models.